To show Claude's answer on the console from Java, walk through the content blocks of the Messages API reply and print the ones that carry text. In the Anthropic Java SDK, a `for` loop over `message.content()` visits each block of the returned `Message`. The filtering comes from an accessor that yields an optional value, so blocks without text are skipped. That accessor is `block.text()`, paired with `ifPresent`, and a second `text()` call on the text block gives the string.

```java
for (var block : message.content()) {
    block.text().ifPresent(textBlock -> IO.println(textBlock.text()));
}
```